**Q: Which Claude Desktop settings control @ file mentions and importing cookies from another browser?**

Two boolean keys, both added in Claude Desktop v20.12914.0 (2026-12-31). `mcpFileMentionsEnabled` lets members add files with @, and `builtinBrowserDataImportEnabled` controls importing cookies from other browsers. Those are the MDM names, used for plist or registry deployment. In a local file or bootstrap remote configuration, the JSON names are shorter and nested:

```json
{
  "mcp": {
    "fileMentionsEnabled": true
  },
  "builtinBrowser": {
    "dataImportEnabled": false
  }
}
```

This example lets members add files with @ and turns cookie import off.